`session.status_terminated` covers both ways a Claude Managed Agents session can end: completion and error. The webhook alone is therefore no evidence of failure. Its payload is thin, so a handler fetches the session by `data.session_id` for the current state. In multiagent sessions the type has a second role. The primary thread's end surfaces as this event, because `session.thread_terminated` is limited to child threads.